**Q: Our Claude apps gateway sits behind an ALB on AWS. What goes in `trusted_proxies`? The office IP range?**

No, use the CIDRs of the subnets the load balancer is attached to. In Anthropic's AWS example (a working example, not a supported production deployment), both the ECS and EKS tracks put an internal Application Load Balancer in front, and its nodes draw addresses from those subnets. Set them under `listen` in `gateway.yaml`:

```yaml
listen:
  trusted_proxies: [<your-alb-subnet-cidrs>]
```

Every host in those subnets then counts as a trusted proxy. Your corporate CIDR, the range allowed into the ALB, must not overlap them. Also keep untrusted workloads out of those subnets, since they could forge client IPs through the `X-Forwarded-For` header.